**A teammate says our company was approved for self-hosted Claude Managed Agents, but the email setup page still tells me to request access. Who do I ask?**

First check whether you need to ask at all. If you belong to a Claude Console organization that already has access to self-hosted Claude Managed Agents, sign in at https://platform.claude.com, switch to that organization, and reload the page.

If none of your organizations has access, the request goes to your Anthropic account team. They are the contact for access to self-hosted Claude Managed Agents.